# What the nda-review skill fixes and what the playbook decides

Anthropic's commercial-legal plugin divides NDA triage between two files. The nda-review skill supplies the list of things to examine. The team's playbook, kept in `~/.claude/plugins/config/claude-for-legal/commercial-legal/CLAUDE.md`, supplies the positions. The skill states that it "does not hardcode thresholds", so whether a check ends up GREEN, YELLOW or RED depends on the playbook.

| Topic | Supplied by the skill | Decided by the playbook |
|---|---|---|
| Definition of Confidential Information | Check scope (marked-only versus everything disclosed), marking requirements and oral-disclosure confirmation windows | The team's position on each; if it is silent on any of them, Claude is told to ask |
| Carveouts | A list of five that are typically present | Which are required and how strictly, what wording variations are acceptable, and what happens when one is missing |
| Jurisdiction | A warning and a flagging rule | The governing-law and restrictive-covenant positions |

Carveouts are the exceptions to an NDA's confidentiality duty. The five that the skill lists cover information that is or becomes public other than through breach, information the receiving party already had, information developed independently without reference to the confidential information, information received from a third party without restriction, and information that law or a court order requires to be disclosed, with notice to the discloser where legally permitted.

On jurisdiction, the skill warns that legal rules on the enforceability of non-competes, non-solicits, fee-shifting and choice of law vary materially from place to place. When an NDA involves a jurisdiction outside the posture the team has configured, Claude is directed to flag that in the output and to note that the triage may not transfer as written.